**We moved from Claude Opus 5 to Claude Opus 5.5. We used to freeze top-level effort to protect our cache. Still necessary?**

Partly. On Claude Opus 5, Claude Sonnet 5, Claude Fable 5, Claude Mythos 5 and earlier models, changing top-level effort between requests can miss the prompt cache for tools, system prompt and messages alike. On other models, Claude Opus 5.5 among them, the cached tools and system prompt are kept and only messages can miss. Your conversation history is therefore still at risk after the move, and it remains wise to plan as if a top-level effort change invalidates the whole cache. To vary effort on the Claude API while keeping everything cached, append per-message effort instead.